# Four Mistakes When Fetching Agent Outputs With the C# SDK

An agent in Claude Managed Agents (beta) hands over its deliverables by writing them to `/mnt/session/outputs/`. The C# code that retrieves them is short, and four errors are easy to make in it.

**Leaving out `Betas`.** Methods under `client.Beta` add their beta header themselves, which makes it tempting to pass `ScopeID` alone. The `ScopeID` filter needs the Managed Agents value set explicitly:

```csharp
var files = await client.Beta.Files.List(new()
{
    ScopeID = session.ID,
    Betas = ["managed-agents-2026-04-01"],
});
```

The result is iterated with `await foreach (var file in files.Paginate())`.

**Downloading every entry.** Each listed file has a `Downloadable` property. Skip an entry unless it is `true`:

```csharp
if (file.Downloadable != true) continue;
using var download = await client.Files.Download(file.ID);
```

The listing call is on `client.Beta.Files`, while the download call is on `client.Files`.

**Building the path from `file.Filename`.** Your code did not pick that name; the agent or the uploader did. Save under the ID, with `outDir` as a directory that your code created:

```csharp
await using var target = File.Create(Path.Combine(outDir.FullName, file.ID));
await (await download.ReadAsStream()).CopyToAsync(target);
```

The filename is still useful in a log line next to the ID, where it tells a reader which saved file is which.

**Giving up after one listing.** Suppose the agent says that it wrote `summary.csv`, the session goes idle, and the list does not include the file. That is not proof of a failure, because outputs can take a few seconds to be listed after the idle. Call `client.Beta.Files.List` again before reporting the file as missing.